**My first Claude prompts come out vague. Did Anthropic ever ship a helper for the writing step itself, and how long has it been around?**

Yes. The helper is the prompt generator, a tool that became available in the Developer Console (Anthropic's web console for API developers) on May 10, 2024. It helps you guide Claude to produce a high-quality prompt tailored to your specific task, so the result targets your job, such as summarizing support tickets or tagging product reviews. Anthropic also published a blog post about the prompt generator alongside the May 2024 release. Checking a finished prompt is a separate step: automatic test case generation and output comparison reached the Developer Console later, on July 9, 2024.